**I've been running engineering teams for years, and my recollection is that Doctolib's Claude Code story was about managing it across the whole engineering org. Do I have that right?**

You do. According to the description of the Code with Claude London session "Building AI-native at enterprise scale: monday.com, Doctolib and Delivery Hero," Doctolib governs Claude Code across its entire healthcare engineering organization. The description gives the scope as the full engineering org and presents governance as Doctolib's particular bet on Claude. The other two companies in the session went different ways: Delivery Hero built an autonomous agent that merges pull requests, and monday.com put Claude inside its product.